`agent-runtime` is the Git branch where the Long-Horizon Coding Agent Demo (the archived repository anthropics/riv2025-long-horizon-coding-agent-demo) tracks progress, by way of commits pushed to it while the agent builds a feature. When the work is complete, the `agent-complete` label is added. The deploy preview workflow follows, building the app and deploying it to CloudFront.